Connectors let Claude work directly with the systems a person uses. For account research in Claude Cowork, where the goal is a one-page brief on a sales account, the user adds one connector for each tool Claude should use, such as Salesforce and Google Drive. The user stays in control of permissions and access for those tools.